To find out which encryption key applies to an MCP request or response that passes through a Claude Enterprise MCP tunnel, identify the Claude product that sent it. The traffic is covered the same way that product's data is. The deciding factor, for organizations with customer-managed encryption keys, is the key coverage of the sending Claude product.